Sentences in an oncall handoff report are about the system and the customer. What a service did, or what happened to the people using it, takes the subject position, while the oncall engineer is kept out of that position. The handoff report template of the `oncall-handoff` skill, in the claude-tag-oncall plugin of the anthropics/claude-tag-plugins repository, lists this among its writing rules.